**From observed failures to a minimal Agent Skill**

To learn whether an Agent Skill (a `SKILL.md` instruction package for Claude) helps, a developer needs a before-and-after comparison. Begin by giving Claude typical tasks without any Skill and recording what fails or what context is absent. Turn those gaps into three test scenarios, and measure the no-Skill performance as a baseline. Next, write only as much instruction as closes the gaps and passes the tests. Finally, rerun the scenarios, check results against the baseline, and keep refining. This five-step sequence is called evaluation-driven development.